Sofia develops software for a community choir whose online rehearsals draw a changing number of singers. She wants everyone shown in equal tiles that rearrange as people come and go.

The `GalleryView` class in the Custom Video guide of the partner-built Zoom plugin (Anthropic's knowledge-work-plugins GitHub repository) lays out a Zoom Video SDK grid. It shows up to `maxPerPage` participants, 25 by default, and sizes the cells from the container:

```javascript
const count = Math.min(this.participants.length, this.maxPerPage);
const cols = Math.ceil(Math.sqrt(count));
const rows = Math.ceil(count / cols);

const cellWidth = this.container.clientWidth / cols;
const cellHeight = this.container.clientHeight / rows;
```

With ten singers, that gives four columns and three rows. Each cell is drawn with `stream.renderVideo` at quality 2, on a scale of 1 to 4. The calculation lives in `updateLayout()`, and both `addParticipant` and `removeParticipant` call it, so Sofia's grid is recomputed at every arrival and departure.